**The museum guide cannot open the museum's pages**

An audio-tour startup has an agent look up exhibit details online. After the sandbox was restricted to the startup's own API, page lookups began failing. The developer is puzzled, since web lookups happen outside the sandbox.

In Claude Managed Agents (beta), the `web_search` and `web_fetch` tools do run on Anthropic's servers. Under `limited` networking in a cloud environment, however, `allowed_hosts` applies to them too. `web_fetch` returns an error result to the agent for a URL on an unmatched host, and `web_search` omits results from unmatched hosts. Adding the museum's host solves it, shown here in Python:

```python
environment = client.beta.environments.create(
    name="exhibit-research",
    config={
        "type": "cloud",
        "networking": {
            "type": "limited",
            "allowed_hosts": ["api.example.com", "museum.example.org"],
        },
    },
)
```

One side effect applies: a host added for these tools is also open to the sandbox.